# Planning note: predicting the cache cost of three features on a Claude API agent

An agent with working prompt caching has three features queued. The baseline is simple. Claude bills a cache write only for the tokens past the highest cache hit, so each turn reads the accumulated history and writes just the addition. `usage.cache_creation_input_tokens`, the count of tokens written at the roughly 1.25× premium, therefore stays near the previous assistant output plus the new input.

| Feature | Risk | Visible in a payload diff? |
|---|---|---|
| Add a dynamic field to the system prompt | The prefix changes upstream of the `cache_control` breakpoint | Yes |
| Rewrite older conversation history | The prefix changes upstream of the breakpoint | Yes |
| Enable thinking | On a model that strips prior-turn thinking blocks, the cache is invalidated server-side | No, and cache diagnostics cannot localize it either |

The first two are typical causes of caching regressions, along with a tool list that stops being deterministic. The third risk applies only to models that strip those blocks.

All three can produce one symptom: `cache_creation_input_tokens` close to the full conversation size on every request. The order of investigation matters. Two causes leave payload diffs and cache diagnostics empty, namely thinking-block stripping and the 20-block lookback window, which a single turn of more than 20 positions exceeds. Both are ruled out first, from the model and the shape of the turn, before anyone hunts for a rewritten prefix.

**Rollout rule.** Each feature is followed by a fresh reading of the `usage` fields. They are the only ground truth for caching, and they need rechecking whenever prompt-assembly code changes, not just at setup.